Starting a run in Claude Managed Agents means naming the existing agent and environment, and it can also involve a label, a mounted repo and a spend limit. The agent reference goes in `agent` (with or without a `version`), the environment in `environment_id`, a label such as "Code review session" in `title`, a repo in `resources`, and the limit in `budget`. Alongside them you can send `"async_tools": {"type": "enabled"}`. All are fields of the `POST /v1/sessions` body under the `managed-agents-2026-04-01` beta. This body omits `version` and caps spend at $25.00:

```json
{
  "agent": { "type": "agent", "id": "agent_abc123" },
  "environment_id": "env_abc123",
  "async_tools": { "type": "enabled" },
  "budget": {
    "type": "limit",
    "max_list_cost": { "amount": "2500", "currency": "USD" }
  }
}
```